**Writing plugin paths that Claude Desktop on 3P can find**

For a plugin in a marketplace repository to show up on the **Plugins** page of Claude Desktop on 3P, its `source` in `marketplace.json` should spell out the whole path. The form is `./`, then the path from the root of the repository, with forward slashes. A plugin kept in the folder `plugins/expense-policy` is listed like this:

```json
"source": "./plugins/expense-policy"
```

A shorter path that counts on a shared base folder fails, because Claude Desktop never adds the value of `metadata.pluginRoot` to a plugin's path.